# Glossary: thinking terms for Claude Sonnet 5.6 on the Messages API

**Adaptive thinking.** The only thinking mode that Claude Sonnet 5.6 accepts. The model determines when and how much to think. Request it with `thinking: {"type": "adaptive"}` or omit the field.

**Thinking budget.** A fixed token allowance, written `thinking: {"type": "enabled", "budget_tokens": N}` on models such as Claude Sonnet 4.6. Claude Sonnet 5.6 answers it with a 400 error:

```text
"thinking.type.enabled" is not supported for this model. Use "thinking.type.adaptive" and "output_config.effort" to control thinking behavior.
```

**`display`.** A field of the thinking configuration that makes thinking text visible. Ruby spells it `display_`, and C# and Go spell it `Display`. It takes one of these values to expose text:

- `"summarized"` gives summaries of the reasoning together with the progress updates that the model writes between tool calls.
- `"updates"` gives only a summary of each progress update, and works only with the `thinking-display-updates-2026-08-18` beta header.

**`max_tokens`.** The output limit, named `maxTokens` in Java and PHP and `MaxTokens` in C# and Go. On Claude Sonnet 5.6, thinking counts toward it and is billed as output.

**`stop_reason: "max_tokens"`.** The sign that the limit was reached. Claude Sonnet 5.6 can hit it while still thinking, so the response may hold no text. Code should check the stop reason.

**Prefix check.** The verification that the API performs when a request to Claude Sonnet 5.6 includes a previously returned `thinking` block. The prefix is everything ahead of that block: system prompt, tools and every earlier message. If any of it changed, the default outcome is a 400 error containing "bound to a different conversation".